**I always assumed tuning an Agent Skill description means choosing between narrower and wider. Can it really be both?**

It can, because what the skill does and when it applies are separate things. Compare two `SKILL.md` descriptions:

```yaml
# Before
description: Process CSV files.

# After
description: >
  Analyze CSV and tabular data files — compute summary statistics,
  add derived columns, generate charts, and clean messy data. Use this
  skill when the user has a CSV, TSV, or Excel file and wants to
  explore, transform, or visualize the data, even if they don't
  explicitly mention "CSV" or "analysis."
```

On what the skill does, the second is more specific: summary statistics, derived columns, charts and cleaning replace the vague "process." On when it applies, it is broader: TSV and Excel files count alongside CSV, and so do requests that lack the obvious keywords.